`meeting_uuid` and `session_id` are the webhook payload fields that supply the middle value of the Zoom RTMS handshake signature message. Meetings use `meeting_uuid`. Webinars use `meeting_uuid` as well, and the Zoom plugin's RTMS guide in anthropics/knowledge-work-plugins flags as important that they do not use `webinar_uuid`. Video SDK sessions use `session_id`.

```javascript
// For meetings and webinars: use meeting_uuid
const message = `${clientId},${meetingUuid},${streamId}`;
// For Video SDK: use session_id
const message = `${clientId},${sessionId},${streamId}`;
```